Lucía develops a lab-notebook agent for a university chemistry group. Her agent already shows the model a short list of available procedures, and she now has to decide at what moment the complete write-up of a procedure enters the conversation.

In Agent Skills, the open standard where each skill is a directory with a `SKILL.md` file, that write-up is tier 2 of progressive disclosure, the three-tier loading strategy. Tier 2 is called the instructions, and it consists of the full `SKILL.md` body. It loads when the skill is activated, meaning when the model decides from the tier 1 catalog of names and descriptions that the skill is relevant.

The recommended size for the body is under 5000 tokens. Lucía's agent should leave each body out at session start and load it only on activation.